**Q: We keep finding out about vendor auto-renewals after the fact. Does Anthropic's claude-for-legal repository have anything for that?**

Yes. The commercial-legal plugin in the claude-for-legal GitHub repository includes a skill called renewal-tracker. It maintains a renewal register, a file listing each contract's term and notice dates, and uses it to show contracts whose cancel-by deadlines are approaching and to warn before notice windows close. The skill is meant for requests such as "what's renewing soon", "did we miss a cancellation window" or "add this to the renewal tracker", and it can also run on a schedule. It receives handoffs from saas-msa-review, another skill in the same plugin, so a renewal clause found during a review can be passed into the register.